**How do I make sure that every Claude Desktop SSH session on Amazon Bedrock goes through our company's launcher instead of signing in with the host's AWS profile?**

A launcher is your program on the host that starts Claude Code. To keep sessions on it:

1. Name the launcher on every host that `sshHostAllowlist` allows.
2. Turn on `claudeCodeProcessWrapperEnabled` in the device's managed profile, so that users can't turn it off.
3. To refuse sessions where no launcher is found, also set `inferenceBedrockAwsDir` to a folder outside the user's home directory. That doesn't suit a single sign-on profile, which must stay in `~/.aws`.

Claude Desktop learns about the launcher from the host itself, so add your own controls on the host to keep Claude Code from running without the launcher.